Applying Anthropic styling to slides was a job for which Claude kept writing the same script, Anthropic recounted in January 2026. The company's response was to ask Claude to save that code as a tool for its own use. Anthropic offers the case as a real example of Agent Skills including scripts as tools. The skill's documentation file, slide-decks.md, points to the saved script, `apply_template.py`, like this:

```
Use the `./apply_template.py` script to update a pptx file in-place.
```